`mcp_server_name` is the field by which an `mcp_toolset` entry in a Claude Managed Agents agent's `tools` points to a declared MCP (Model Context Protocol) server. Its value is the server's `name`, which must be unique. The declaration in `mcp_servers` has two more required fields: `type`, set to `"url"`, and `url`, the server's endpoint on the Streamable HTTP transport.

```json
{
  "mcp_servers": [
    { "type": "url", "name": "linear", "url": "https://mcp.linear.app/mcp" }
  ],
  "tools": [
    { "type": "mcp_toolset", "mcp_server_name": "linear" }
  ]
}
```